**Telling `slws_` and `T` workspace identifiers apart**

Two prefixes identify workspaces in the Anthropic Terraform provider's `anthropic_beta_claude_tag_slack_workspaces` data source (public beta). A value starting with `T`, like `T0123ABCD`, is Slack's own identifier and is read from `items.slack.workspace_id`. A value starting with `slws_` is the workspace's identifier, the same prefix used by an item's `id`. Within the origin record for the `enabled` setting, the `slws_` form is the String `slack_workspace_id` inside `items.sources.enabled.slack_workspace`.

```
items.sources.enabled.slack_workspace.slack_workspace_id   (String, read-only)
```